**Q: Why can't I find self-serve steps for going from S3 to Google Cloud Storage with Enterprise Frontier Safeguards?**

That move starts with a conversation. Enterprise Frontier Safeguards (EFS), in beta on Claude Platform, supports customer-owned storage, meaning a bucket you own that workspaces send Sealed Safety Data to. Anthropic limits the number of buckets, so moving from an Amazon S3 bucket to a Google Cloud Storage bucket means talking to your Anthropic account team. The usual S3 bucket-change procedure, where you create and connect a new bucket and then select it in each workspace, isn't something to simply follow for this switch. Whenever you do leave the S3 bucket, keep it and Anthropic's access to it while it shows as **Draining**.